**Questions and Answers: Anthropic's Webinar "Best Practices: Claude for Excel and Claude for PowerPoint"**

*What does the webinar mean by prompting with intent?*
It means going beyond basic requests. The session teaches techniques for aiming a request at particular slides or cells, for chaining edits without losing context, and for getting outputs that match an organization's standards and voice.

*Can Claude carry work from a spreadsheet into a slide deck?*
According to Anthropic's page for the webinar, Claude can open, edit and pass context between Excel and PowerPoint. The example given is moving a chart directly into a presentation without the usual friction of copying and pasting. The webinar demonstrates this capability within an end-to-end workflow.

*Was there an offer attached to the webinar page?*
Yes. The page carried a 30-day free trial of Claude Pro. It required a valid payment method, expired April 1, ended 30 days after redemption, and was subject to the Consumer Terms of Service.

*What happened when the trial ran out?*
The subscription renewed automatically at the then-current Claude Pro price, plus applicable taxes, until the subscriber cancelled. Cancellation was available anytime in account settings.

*Did users in the EU/EEA have different terms?*
They had a right to withdraw from the contract within 14 days of subscribing, with no reason required. That right came with a condition. By starting the free trial and accessing Claude Pro, they consented to immediate performance of the service and acknowledged that the right of withdrawal would be lost once they had fully accessed the digital content during the withdrawal period.